**`MemberRemoveResponse` object (Claude API)**

`MemberRemoveResponse` is an object in the Claude API's organization Workspace Members resource. It has three fields:

```
type: "workspace_member_deleted"
user_id: string
workspace_id: string
```

The `type` field gives the deleted object type. For Workspace Members it is always `"workspace_member_deleted"`, and that value is also its default. The `user_id` field is a string holding the ID of the User, and `workspace_id` is a string holding the ID of the Workspace.